The on-call team behind a ride-booking app wants Claude calls to show up in the tracing dashboard it uses for everything else. Its Claude API organization has zero data retention (ZDR), and an engineer asks whether trace records change that.

OpenTelemetry export on `/v1/messages` produces spans, the individual trace records. The feature is eligible for Legacy ZDR and Enterprise Frontier Safeguards ZDR (EFS ZDR, in beta), and each span has the same ZDR eligibility as the feature that produces it. It is not HIPAA eligible, although HIPAA organizations can export metadata.

SDK spans travel directly from your environment to your exporter. Once delivered, the data sits outside Anthropic with the service you chose, under that service's retention and access controls. The team therefore sets how long traces are kept in its tracing service.